# Expected and unacceptable conduct in anthropics/k12-teacher-skills, compared

Two lists of five items each define behavior in the Code of Conduct of Anthropic's GitHub repository anthropics/k12-teacher-skills, the project that holds the agent skills included with Claude for Teachers. One list says what participants should do, and the other says what the project does not accept. The table shows both in their original order; the rows are not matched pairs.

| Expected behavior | Unacceptable behavior |
|---|---|
| Using welcoming and inclusive language | Harassment, intimidation or discrimination in any form |
| Respecting differing viewpoints and experiences | Trolling, insulting or derogatory comments, and personal or political attacks |
| Accepting constructive criticism gracefully | Public or private harassment |
| Focusing on what is best for the community and the project | Publishing others' private information without explicit permission |
| Showing empathy toward other community members | Other conduct that could reasonably be considered inappropriate in a professional setting |

Criticism shows how the lists differ. Constructive criticism is something that a participant is expected to accept gracefully, while insulting or derogatory comments and personal attacks are unacceptable. The unacceptable list also ends with an open entry, so it covers more than the acts that it names.

Violations of the Code of Conduct can carry consequences. A participant who violates it may be warned, temporarily banned or permanently removed from project participation, and the project maintainers determine which of these applies. Maintainers are accountable as well: those who do not follow or enforce the Code of Conduct may face the same consequences.